**Where the output of `/context` or `/usage` shows up in the TypeScript Agent SDK**

Commands like `/usage` and `/context` can be passed as the prompt of a Claude Agent SDK `query()` call. What they print comes back in an `SDKAssistantMessage`, so that is the message to read. The similarly themed system subtype `"local_command_output"` is the wrong place to look: it belongs to `SDKLocalCommandOutputMessage`, a message type that Claude Code does not send.

```typescript
import { query } from "@anthropic-ai/claude-agent-sdk";

for await (const message of query({ prompt: "/context" })) {
  console.log(message); // the command output is in an SDKAssistantMessage
}
```